**Do I have to rebuild the message from deltas when streaming in C#?**

*I've always assumed streaming means doing my own bookkeeping: a buffer for text, another for tool inputs, variables for the stop reason and usage. Before I write all that for the Claude API C# SDK, is there a recommended structure?*

Skip that code. When you stream with the Claude API C# SDK, the SDK builds the final `Message` for you, including its content, tool inputs, stop reason and usage. Delta events, the incremental pieces that arrive during the stream, should not be stitched together by hand to produce that object.

```csharp
Message message = await client.Messages.CreateStreaming(parameters).Aggregate();
```

If you also want to react to events as they arrive, pass a `MessageContentAggregator` to `.CollectAsync(aggregator)` while reading, then call `aggregator.Message()`.